Priya, a paralegal, has written a community skill that includes several court forms and a checklist tied to current law. She wants people who install it to know how recently she checked that material.

The legal-builder-hub plugin in Anthropic's claude-for-legal GitHub repository has a convention for this. When a skill bundles reference content under `references/`, such as regulations, statutes, procedures, forms or checklists keyed to current law, its author declares the freshness of that content in the `SKILL.md` frontmatter. There are four fields: `last_verified`, `freshness_window`, `freshness_category` and `verified_against`.

```yaml
---
name: my-legal-skill
description: ...
last_verified: 2026-04-15
freshness_window: 6 months
freshness_category: regulatory
verified_against:
  - https://www.ecfr.gov/current/title-16/part-312
---
```

Priya fills in the date she last confirmed the references, how long that check holds, the kind of content, and the addresses where she checked.